**Q: I was told Claude for M365 only edits Word and Excel files. Correct?**

That list is incomplete. Claude for M365 provides in-document editing across four applications: Word, Excel, PowerPoint, and Outlook. Anthropic's on-demand webinar "Cowork Workshop: Foundations" covers Claude for M365 as one way to use Cowork wherever your work lives, Cowork being the mode of Claude that Anthropic describes as going beyond chat to delegate real, multi-step work. The webinar pairs it with Claude in Chrome, which it presents for web apps and dashboards, while Claude for M365 covers editing inside documents in those four applications.